**People on my team keep calling MCP servers "modern", "legacy" or "dual-era". Are those just casual labels, or do they mean something specific?**

They are defined terms in the Model Context Protocol (MCP) specification, revision `2026-07-28`. "Modern" describes protocol versions that convey version, identity and capabilities as metadata on each request, which means revision `2026-07-28` and later. "Legacy" describes versions that set up a session through an `initialize` handshake, which means `2025-11-25` and earlier. "Dual-era" applies to an implementation, either a client or a server, that supports versions of both kinds. So a server that handles only `2025-11-25` is legacy, one that handles only `2026-07-28` is modern, and one that handles both is dual-era.